**Bright Data plugin: prompts for scraping, search and extraction**

The Bright Data plugin is used through natural-language prompts in Claude Code. Its Claude marketplace listing suggests these examples:

- "Scrape https://example.com as markdown" fetches a webpage as clean text.
- "Search Google for 'best hiking trails in Colorado'" returns structured search results.
- "Get the product details from this Amazon URL" or "Extract the Instagram profile data for @natgeo" pulls structured data from supported platforms.